**Q: Role permissions endpoint, second page of results. Do I send `page=2`?**

Send a cursor, not a page number. The List RBAC Role Permissions endpoint of the Claude API (`GET /v1/organizations/rbac_roles/{rbac_role_id}/permissions`, Claude Enterprise organizations only) returns two pagination fields. `has_more` is a boolean that says whether results exist beyond the current page. `next_page` is an opaque cursor string, or null. Take the `next_page` value from one response and pass it unchanged as the `page` query parameter of the next request.

If a response contains `"has_more": true` and `"next_page": "eyJjdXJzb3IiOiAicmJhY19yb2xlXzAxIn0"`, the follow-up call is:

```bash
curl "https://api.anthropic.com/v1/organizations/rbac_roles/$RBAC_ROLE_ID/permissions?page=eyJjdXJzb3IiOiAicmJhY19yb2xlXzAxIn0" \
    -H 'anthropic-version: 2026-10-21' \
    -H "Authorization: Bearer $ANTHROPIC_API_KEY"
```

Repeat until `has_more` is false.